**New to Claude Managed Agents. What are the steps to version-control my agent's skills in Git and have a session use them?**

Skills are reusable, filesystem-based instructions and resources for an agent. In Managed Agents (beta), the steps are:

1. Give each skill its own directory at the repository root, so its file is `.claude/skills/<skill-name>/SKILL.md`.
2. Write `SKILL.md` in the same format as an uploaded custom skill.
3. Mount the repository through a `github_repository` resource when the session starts.
4. Run the session on a cloud sandbox, since self-hosted sandboxes don't support that resource.

One warning matters: the platform loads these files as agent instructions with no review step. Anyone who can commit to the repository can change what the agent is told, so mount only repositories you trust.